**Team libraries yes, individual drives no?**

A construction firm's operations manager asks Bogdan in IT to let Claude search the shared SharePoint project libraries while ignoring OneDrive, where site supervisors keep outdated drafts. Bogdan has spent an afternoon hunting for two checkboxes.

Those checkboxes don't exist. Claude's Microsoft 365 connector has no separate setting for OneDrive files or for SharePoint files. For work or school accounts, its file search needs a permission that covers both locations: Files.Read.All, Files.ReadWrite.All or Sites.Read.All. Bogdan can keep file search for both, or block both by revoking Files.Read, Files.Read.All, Files.ReadWrite.All, Sites.Read.All and any other Files or Sites permission in Microsoft Entra. If search stays on, permissions are delegated, so each user reaches only data they already have permission for.